Olu runs a nightly job that calls Claude Code with `-p` to triage issues. The job still passes after an upgrade and prints no startup notice, but the team's telemetry dashboard has been empty for days.

From Claude Code v2.1.282, project settings (`.claude/settings.json`) and local settings (`.claude/settings.local.json`) can't set the OpenTelemetry `env` variables that turn telemetry on, direct it, or choose its content, apart from a few off values. A local interactive session announces this at startup. A non-interactive `-p` run shows no notice, and neither does an Agent SDK session. The way to catch it is to check that the collector, the service receiving the telemetry, still gets data after the upgrade.

Since it doesn't, Olu moves the variables out of the repository's settings. Four places work: user settings, managed settings, the job's environment, or a file passed with `--settings`.